**`inferenceCredentialHelper` with Bedrock Mantle**

`inferenceCredentialHelper` configures a credential helper for Claude Desktop on 3P (Claude Desktop running on third-party inference). A credential helper is an executable that prints the bearer token to stdout at runtime. With Amazon Bedrock Mantle, the Anthropic-native API surface of Amazon Bedrock, it is the approach to use when the token must not be stored statically. The credential is still a bearer token, which is the only kind that Mantle supports.